Turning a subagent into a tool that returns a structured result was the single change tried on 2026-10-09 in one recorded run of the support-desk example from Anthropic's anthropics/single-agent-loop-kit repository. The subagent was `diagnostics`, which reads a device log and hands back a short summary. The person directing the session picked this change, worklist item 4, ahead of the default order. Every variant used `claude-opus-5`. The change was scored as `v1` and sits at commit 52251d4 on the `as-tool-diagnostics` branch. The kit files this work as its "as-tool" example run.